Ranking many legacy systems fairly depends on measuring each one in the same way. Complexity is therefore taken as the sum of `scc`'s per-file complexity divided by KSLOC (thousands of source lines), plus the single most complex file. A source file counts toward documentation coverage only when its opening comment describes it, not merely a license; architecture docs also count. Lines and dominant language come from `cloc --csv`, then `scc`, then `find` + `wc -l`. File count, dependency freshness (manifest age or pinned-version count) and the COCOMO index complete the per-system row gathered by `modernize-assess` in the code-modernization plugin's Portfolio mode.